**Rejected or accepted: an outcome that isn't fixed**

Delete an early message from a Claude API conversation, resend the later thinking blocks, and specify no `prefix_mismatch_behavior` (a beta setting). On some models with preserved thinking you can't assume how that prefix check failure ends, because the request may be refused with a 400 or may go through silently. Code should be ready for either. The models with this two-way default are Claude Haiku 5.5, Claude Sonnet 5.5, Claude Opus 5.5, and Claude Fable 5.1, labeled "Possible 400 error."